A teaching assistant in mathematics tries to open Claude before office hours. The university sign-in step keeps failing, and he can't get into his account. He looks for a setting to change on his own side and wonders whom to contact.

His university-sponsored Claude for Education account uses SSO, short for single sign-on, which lets people log in with their institution's credentials. The SSO configuration is managed by the Primary Owner or Owner on the account, roles with control over the university's Claude for Education setup.

For that reason, a user who struggles with SSO or login should contact the university's dedicated support channel to troubleshoot. The teaching assistant sends his description of the failure to that channel.